**Which URL and credentials list memory stores on your platform?**

List Memory Stores is a beta endpoint whose method and path are `GET /v1/memory_stores`. It has documented requests for three platforms. All three send `anthropic-version: 2026-10-21` and `anthropic-beta: agent-memory-2026-07-22`, and they differ in the address and in how the caller authenticates.

**If you call the Claude API directly,** use `https://api.anthropic.com/v1/memory_stores` and present your API key as a bearer token with `Authorization: Bearer $ANTHROPIC_API_KEY`.

**If you use Claude Platform on AWS,** the address includes your region: `https://aws-external-anthropic.$AWS_REGION.api.aws/v1/memory_stores`. The request is signed with SigV4, the AWS request-signing scheme, rather than carrying a bearer token. In curl that takes `--aws-sigv4 "aws:amz:$AWS_REGION:aws-external-anthropic"` and `--user "$AWS_ACCESS_KEY_ID:$AWS_SECRET_ACCESS_KEY"`. Two more headers go with it, `x-amz-security-token: $AWS_SESSION_TOKEN` and `anthropic-workspace-id: $ANTHROPIC_AWS_WORKSPACE_ID`.

**If you use Google Cloud (Anthropic managed),** the project and workspace belong to the path, ahead of the endpoint itself:

```
https://claude.googleapis.com/v1/projects/$ANTHROPIC_GOOGLE_CLOUD_PROJECT/locations/global/workspaces/$ANTHROPIC_GOOGLE_CLOUD_WORKSPACE_ID/invoke/v1/memory_stores
```

The bearer token there comes from gcloud: `Authorization: Bearer $(gcloud auth application-default print-access-token)`.

The workspace is named in a different place in each case. The AWS request puts it in a header, the Google Cloud request puts it in the URL, and the direct Claude API example names no workspace.